Reusing a call's `tool_use_id` while keeping `"status": "running"` gives Claude a look at unfinished work. An application on the Claude Messages API that has already answered a slow call as running can add another block for it:

```json
{
  "type": "tool_result",
  "tool_use_id": "toolu_01",
  "content": "Job 12: 120 of 228 tests done so far. FAILED test_login",
  "status": "running"
}
```

Claude now knows about the `test_login` failure although the suite is still going. Async tools call this kind of late result, one that is also a running result, a progress update.